**Handover letter: the C# document service and its prompt cache**

Welcome aboard. You are inheriting a C# service that uses Resumable Messages, the beta Claude feature that continues a paused turn by sending another request. Here is what to know about its input costs.

We run on Claude Models on Google Cloud (Google managed). Notice the parenthesis, because there is also an Anthropic managed offering on Google Cloud. Both have Resumable Messages in beta, as do the Claude API and Microsoft Foundry, so those are the options outside AWS if we ever relocate.

Each time we resume, the earlier output that the model sees is billed as input. The block that was still incomplete counts toward `input_tokens`. Because we use prompt caching, the finished blocks up to a cache breakpoint count as either cache writes or cache reads.

When you see a cache write you didn't expect, consider four causes:

1. The response ran long enough for a 5-minute cache to expire, so the resuming request stored the prompt again.
2. The turn's earlier output left the last cache write outside prompt caching's lookback window.
3. Something changed `MaxTokens`, the C# SDK's name for `max_tokens`. Go shares that spelling, PHP uses `maxTokens`, and Java uses `.maxTokens()`.
4. The order of the request's JSON fields triggered the write.

Causes 3 and 4 are platform differences of the Google managed offering, and they are the ones our code controls most directly. In reviews, I ask whether a change alters `MaxTokens` or the JSON field order between the requests of a turn.